Halfway through a database migration, Luis wants to try a second approach from the same starting point without giving up the conversation he is in. He remembers a Claude Code command that used to launch a helper inside his session and is unsure what it does today.

Claude Code 2.1.212 changed `/fork`. It copies the conversation into a new background session while the user keeps working, and the copy has its own row in `claude agents`. The in-session subagent that `/fork` used to launch became `/subtask`.

```
/fork       copy into a new background session
/subtask    the in-session subagent
```

For his parallel attempt, Luis types `/fork`, carries on in the original session and finds the copy in `claude agents`. When the session has no title, the copy is named after his prompt. For the older behavior, he uses `/subtask`.